**Q: Claude Code follows the first half of the CLAUDE.md in one of my subfolders and ignores the rest. I thought these files always loaded whole?**

Files that load on demand no longer always do. A subdirectory `CLAUDE.md` or an on-demand rules file, such as a path-scoped rule, has a per-file size limit. If the file exceeds it, Claude is given only the opening part, followed by a note telling it to use the Read tool for the remainder. Unless and until Claude chooses to read further, the later instructions are outside its context.

Your expectation matches older behavior: before v2.1.309, Claude Code didn't apply this limit to on-demand files. Check whether your file is over the limit, and shrink it if so.